An API key typed into the in-app configuration window of Claude Desktop on third-party (3P) is protected by the platform's secure storage once the app is at 4.4212.0 or newer. Windows uses DPAPI, macOS uses Keychain, and Linux uses GNOME Keyring or KWallet, in each case only where the app can use it. Keys left over from older versions get encrypted the next time the app starts with secure storage available. These keys live in the `configLibrary/` files.